**In my experience, environment variables override JVM flags. Does the Anthropic Java SDK work that way when both are set?**

It works the other way around. The system property wins over its matching environment variable: `anthropic.apiKey` beats `ANTHROPIC_API_KEY`, `anthropic.authToken` beats `ANTHROPIC_AUTH_TOKEN`, and `anthropic.baseUrl` beats `ANTHROPIC_BASE_URL`.

That ordering isn't a reason to supply secrets as system properties on the command line. When a credential comes from outside your code, put it in the environment variable and skip the `-D` flag, because other users of the same computer might be able to read the command line. If a launch script still passes `-Danthropic.apiKey`, remove the flag; while it's there, the SDK prefers it to whatever you export as `ANTHROPIC_API_KEY`.